`webhook_url_changed` is an optional boolean or null on the `inference_hooks_config_updated` activity in the Claude Compliance API (`GET /v1/compliance/activities`). It records whether the update changed the Inference hooks endpoint address, including a port, path or query that the `webhook_url` field does not show. The value is null or absent in two cases: on the record written when the organization's Inference hooks setting was turned on, which sets `enabled` to false and changes no address, and on activities recorded before the field was set on every save.